**Claude Code wrong-build error and `claudeCode.claudeProcessWrapper`**

```text
Claude Code could not be started from <command>: it is the <system> build, and this computer needs the <build> build
```

This error means the Claude Code program being launched is the wrong platform build for the computer. The fix depends on whether you set `claudeCode.claudeProcessWrapper`. If you did, point that setting at a program built for `<build>`. If you did not, install the VS Code extension package for `<build>`, the build named at the end of the message.